Hiro works in a very large repository and has packed his Claude Code bar with the full path, the branch and a list of changed files. Now the text gets cut off, and the bar lags while he works.

Two habits address these symptoms in the Claude Code status line, the bar that shows a script's output. The first is to keep output short: the status bar has limited width, so long output may get truncated or wrap awkwardly. The second is to cache slow operations. The script runs frequently during active sessions, so commands like `git status` can cause lag.

Hiro can write the git information to a temp file and refresh it only every 5 seconds. He names the file after the `session_id` field of the JSON input, which is stable within a session and unique across sessions:

```bash
input=$(cat)
SESSION_ID=$(echo "$input" | jq -r '.session_id')
CACHE_FILE="/tmp/statusline-git-cache-$SESSION_ID"
```